# Where Rust types meet JSON in the Anthropic Rust SDK

Every request and response in the Anthropic Rust SDK (beta) has a type, and the SDK extends that idea to types that you define. Types meet JSON in three places.

Two of them need the SDK's `schemars` Cargo feature along with serde's `derive` feature, and one command adds both:

```bash
cargo add anthropic schemars serde --features anthropic/schemars,serde/derive
```

## Tool inputs

A tool's input is described to Claude by a JSON schema. When a struct derives `serde::Deserialize` and `schemars::JsonSchema`, `schemars` generates that schema from the fields and doc comments, which replaces a hand-written one.

```rust
#[derive(serde::Deserialize, schemars::JsonSchema)]
struct GetWeather {
    /// The city to look up
    city: String,
}

let tool = Tool::for_type::<GetWeather>("get_weather").description("Get the weather in a city");
```

The tool joins a request through `.add_tool(tool)` on the `MessageCreateParams` builder.

## Structured outputs

The same two derives can shape the reply itself. `parse()` constrains the reply to JSON that matches the type and then deserializes it. With params that select `Model::ClaudeOpus5_6`:

```rust
#[derive(serde::Deserialize, schemars::JsonSchema)]
struct Order {
    product: String,
    /// Unit price in dollars
    price: f64,
}

let reply = client.messages().parse::<Order>(params).await?;
let Order { product, price } = reply.parsed_output?;
```

The value lives in `parsed_output`, which is unwrapped with `?`.

## The SDK's own response types

Responses are checked against types such as `Message`. A response that doesn't fit makes the call return `CallError::Decode`, one variant of the SDK's `CallError`. The data is still reachable, because `unvalidated()` on the error allows reading single fields:

```rust
Err(CallError::Decode(error)) => {
    if let Some(message) = error.unvalidated::<Message>() {
        println!("{}", message.id()?);
    }
}
```

In that match arm, the ID is read with the method `id()` followed by `?`, whereas a validated message exposes the field `message.id`.